**Who refreshes the token in a long-running worker?**

*My Python worker for Claude Models on Google Cloud (Anthropic managed) runs for days. I'm passing my own token function and assume the client renews the token when it ages out. Correct?*

In Python, renewal is your job. A token provider is a function or token source that returns an access token, and the SDK client asks it for a token on every request. Caching and refreshing are left to your code.

```python
from anthropic import AnthropicGoogleCloud

def get_token():
    ...  # return a valid access token; cache and refresh here

client = AnthropicGoogleCloud(token_provider=get_token)
```

Google access tokens are short-lived, so `get_token` shouldn't return one stored value forever. Go behaves differently: its client takes an `oauth2.TokenSource` and caches the token until the token expires.